**I've been hunting for the ID of one old-style claude.ai project and I'm stuck. I can't view spend, and neither the Analytics API nor the Compliance API is turned on for us. Is there any other way to tag it?**

There is. Ask someone who can edit that project to add the tag in claude.ai directly.

What you are calling old-style is a classic project, as opposed to one in the new projects experience. Its ID normally comes from the spend CSV export, the Claude Enterprise Analytics API, or List projects in the Compliance API. When none of those is open to you, tagging in claude.ai replaces the call to the beta project tag endpoints. The person doing it needs the ability to edit the project.